Typing personal or business details into a PDF form by hand is a chore that can be delegated in the Claude app. The person supplies their information along with context about how the form's questions should be answered, then asks Claude to complete it. Claude fills out the PDF from that context. Anthropic includes this ability in file creation, under which Claude works directly on PDFs, documents, spreadsheets and presentations.